CMEK on Claude Enterprise is limited to a single key per organization, and that key protects the organization as a whole. The abbreviation stands for customer-managed encryption keys: a key in your own key management service wraps the data keys Anthropic uses on your stored data. The Enterprise scope differs from Claude Platform, where a key protects a workspace instead.